**`$packageManagers` and the public-pages entry**

In Claude Desktop 20.3155.0 or later on third-party (3P), this `allowedEgressHosts` list opens public web pages to Web Fetch, and opens GitHub and common package manager sites such as npm and PyPI to both shell commands and Web Fetch:

```json
[
  { "host": "*", "tools": ["WebFetch"] },
  { "host": "$packageManagers", "surfaces": ["claude", "code"] }
]
```

Because every entry is an object, the list doesn't limit the built-in browser. To keep the browser closed, add `"none.invalid"`, which matches no website, and leave `builtinBrowserAllowedDomains` empty. `$packageManagers` includes `github.com`, so a shell command can send data there with any account's credentials.